HTTP status 403 is shared by every specific error code that can come back from `GET /v1/organizations/claude_tag/bundles/{bundle_id}`, so the status alone does not tell them apart. Reading `error.details.error_code` shows which one occurred: `organization_level_scoped_api_key_required`, `compliance_configuration_restricted`, `claude_tag_writes_not_enabled`, or `api_key_scope_missing`. These four belong to Get Bundle, the beta Claude API endpoint that retrieves a Claude Tag Bundle and that can return general HTTP errors too.